Six pollutants, PM2.5, PM10, O₃, NO₂, CO and SO₂, can be viewed with their detailed concentrations inside a Claude conversation. A user who wants those individual figures gets them from an interactive widget powered by Tomorrow.io. That widget is called Pollutant Breakdown, one of the eight offered by the Tomorrow.io Weather MCP App in the Claude marketplace.